**Q: Where do eval results go in the single-agent-loop-kit? And what's a "flow dir"?**

In Anthropic's single-agent-loop-kit, the eval runner takes a variant name and writes one JSON row per task and rep (a repeated run of that task) to this path:

```
.claude/hillclimb/<flow>/<variant>/results.jsonl
```

Here `<flow>` is any short name you choose for the eval, and that folder is the "flow dir" that `compare.py` takes. The variant is the version being run; the unchanged system, for example, runs as `baseline`. This layout is written by `/claude-api build-eval`, and it is read by `scripts/compare.py` and `/claude-api hillclimb`.